**API key or third-party authentication hides `/web-setup`**

Authenticating the Claude Code CLI with an API key or through a third-party provider is the most common reason that `/web-setup`, the command for connecting GitHub to cloud sessions, is hidden. Recovery has three steps: delete whichever credential outranks a `/login` sign-in, restart Claude Code, and sign in to your claude.ai account with `/login`. The symptoms are `No commands match "/web-setup"` in the command menu, `Unknown command: /web-setup` after submitting, or a notice that it's unavailable.